Privacy masking is the Zoom Cobrowse SDK feature that hides sensitive information from agents. The features reference in the partner-built Zoom plugin for Claude shows two ways to apply it. The first is a data attribute added to individual HTML elements:

```html
<div data-cobrowse-mask="true">Sensitive content</div>
```

The second is a list of CSS selectors given in the options of the `ZoomCobrowse` constructor:

```javascript
const cobrowse = new ZoomCobrowse({
  sdkKey: SDK_KEY,
  token: token,
  masking: {
    selectors: ['.sensitive-data']
  }
});
```